Bringing current information from the web to Claude is the job of one plugin in the Claude marketplace, and the service it uses to do so is Web Search on Amazon Bedrock AgentCore. A user looking for the Claude plugin that puts that AgentCore search to work will find it under the name AWS Web Search.